At a small job-board company, one admin keeps a recurring calendar reminder to open the Claude Console and check two things: that trace export for the résumé-feedback feature still works, and that no teammate has repointed it. The reminder is easy to skip.

Email notifications for telemetry destinations cover both checks. A destination is an OTLP endpoint that receives OpenTelemetry spans from the Claude API. The organization's admins can get an email about configuration events, namely when someone adds a destination or alters where it sends data or what it sends. They can also get one about health events, when a destination's deliveries keep failing or when the API disables it.

The health emails matter because of timing. The API disables a destination once all deliveries have failed for 24 hours, and spans dropped while it is disabled aren't sent later.